# How to run an attack surface analysis with the Claude Security plugin

The Claude Security plugin for Claude Code includes an attack surface analysis. These steps cover starting one and finding its report.

1. **Open Claude Code at the root of the repository.** The analysis covers the entire checkout, and it will refuse to begin from a subfolder.
2. **Use auto mode** for the run.
3. **Start the analysis**, either with the command or in ordinary language:

   ```
   /claude-security:attack-surface-analysis
   ```

   A request such as "run an attack surface analysis of this repository" works too.
4. **Confirm the cost.** A run can last one to two and a half hours and consumes many tokens, so nothing begins until you agree. You can give the answer up front by accepting the cost in the request itself: "run an attack surface analysis; I understand it takes long and uses a lot of tokens".
5. **Keep Claude Code open and the checkout untouched** until the work is finished. If the checkout changes, the analysis normally halts once the stage in progress ends, and the report is marked `unverified`.
6. **Read the results.** The analysis creates `CLAUDE-SECURITY-<timestamp>/` in the folder where you launched Claude Code and fills it with the same report files that a scan writes. Open `CLAUDE-SECURITY-RESULTS.md`. Its status is either `verified` or `unverified`, and an `unverified` report gives the reason. The Coverage section lists what each stage left out. Every stage also has a folder of its own holding its report, full lists and evidence.